**Why a Claude Code debug filter may have no effect**

Debug mode that turns on while ignoring the requested categories can come down to how the filter was typed. Claude Code applies a category filter only when an equals sign joins it to the flag; a space-separated filter yields unfiltered debug mode. The flag in question is `--debug`, and correctly bound filters look like `--debug='mcp,startup'` or `--debug='!mcp'`. The filter is optional, so the flag also works alone.